**How to Find Your Way Around `capabilities/contextual-embeddings` in claude-cookbooks**

Anthropic's claude-cookbooks repository on GitHub has a directory devoted to one method for improving retrieval-augmented generation (RAG). Its contents are laid out like this:

```
capabilities/contextual-embeddings/
  guide.ipynb
  data/
  evaluation/
    README.md
```

1. **Start with the tutorial.** Open `guide.ipynb`, the main tutorial notebook. It belongs to the guide called "Retrieval Augmented Generation with Contextual Embeddings," which teaches how to raise RAG performance by giving each chunk relevant context before embedding it. A chunk is one of the smaller pieces into which traditional RAG typically splits a document for efficient retrieval.

2. **Look in `data/` for input files.** This folder stores the data files meant for examples and for testing.

3. **Read the evaluation instructions.** They are kept in `evaluation/README.md`, and the directory's own README points readers to that file for them.

4. **Use the evaluation scripts.** They sit in `evaluation/`, and Promptfoo is the tool that they use.

Suppose that a developer already has a RAG system that splits documents into chunks and wants better performance from it. That developer would learn contextual embeddings from `guide.ipynb`, draw on `data/` for examples and tests, and turn to `evaluation/README.md` when ready to work with the Promptfoo scripts.